**Why Node.js 22.19 matters to a Python MCP developer**

Node.js 22.19 or a later release is required when testing a Python Model Context Protocol (MCP) server in the browser with the command below.

```bash
mcp dev mcp_server.py
```

The requirement comes from the tool that this command now launches, which is version 2 of the MCP Inspector rather than version 1. The MCP Inspector is the debugging and testing tool included with the Python MCP SDK.